**Q: Levels connector: meals only, or can it log other things?**

It logs a good deal more than meals. From a Claude chat, the Levels connector can log exercise, sleep, weight, water, mindful time, basal body temperature, menstrual flow and notes. These sit alongside meal logging, where you describe a meal and Levels identifies the foods and macros. Levels is a service that connects a continuous glucose monitor, food logs and lab results, and its connector for Claude both shows that data and records new entries. Anything saved as a Log, Levels' term for a logged entry, can later be edited or deleted from Claude too.